Before a server can receive Zoom meeting events over a WebSocket, some work has to be done once in the Zoom Marketplace portal. A Server-to-Server OAuth app must be created. A WebSocket Event Subscription must then be configured for events like `meeting.started` and `meeting.ended`, and its subscription ID collected. These steps make up the setup phase of Pattern 2, REST API + WebSockets, in "Retrieve Meeting Details and Subscribe to Events", a guide in the Zoom plugin (`partner-built/zoom-plugin`, `anthropics/knowledge-work-plugins` repository).